A hiking-trail site summarizes walkers' trip reports with Claude and wants cheaper summaries. Its developer already has an eval, a fixed test set that scores summary quality, and has started a tuning loop. A colleague forwards a general list of money-saving steps and suggests working down it.

The `/claude-api` skill covers this goal in two ways. Its cost-optimization checklist is meant for apps that have no eval. Its cost-hillclimb guidance narrows the general hillclimb loop (run the eval, read failures, change something, rerun) to a cost objective. It adds a lever search order that begins with caching health, pre-registered adoption gates and cost-specific stopping rules.

Inside a hillclimb loop, the cost-hillclimb guidance is the one that applies, and it is read before rounds are planned. The trail site has an eval and a running loop, so the developer follows that guidance and sets the checklist aside.